**One shortcut, different results across the team**

An IT administrator hears two complaints from developers who use Claude Code's fullscreen rendering, a research preview. One says `Ctrl+L` wiped his screen. Another says she pressed it twice and ended up in a new conversation. On the administrator's own up-to-date install, `Ctrl+L` simply redraws the display and keeps the conversation and input.

The version explains each report. Starting with v2.1.260 and before v2.1.280, `Ctrl+L` cleared the screen in fullscreen rendering, and so did `Cmd+K` wherever the terminal let it reach Claude Code. Before v2.1.238, pressing `Ctrl+L` twice within two seconds ran `/clear`, the command that starts a new conversation. Comparing each developer's Claude Code version with those ranges shows which behavior they hit.